The same seventeen requests fail every night. A fitness app has Claude draft workout plans in volume, and its recovery logic resubmits all failures unchanged. Most go through on the second try, but these never do.

Failures in the Message Batches API arrive as `errored` results, and they call for two different responses. In the Python SDK, `result.result.error.error.type` tells which applies. A value of `invalid_request_error` means that the request body has to be fixed before it is re-sent, so repeating it as is won't help. Other errors are server errors, and those requests can be retried directly.

```python
import anthropic

client = anthropic.Anthropic()
for result in client.messages.batches.results("msgbatch_01HkcTjaV5uDC8jWR4ZsDV8d"):
    outcome = result.result
    if outcome.type == "errored":
        if outcome.error.error.type == "invalid_request_error":
            print(f"Validation error {result.custom_id}")
        else:
            print(f"Server error {result.custom_id}")
```

Validation errors go to a developer, and server errors go to the retry queue.